Isolating the Agent SDK is a production consideration for apps modeled on the Simple Chat App, the Claude Agent SDK demo with a React frontend and an Express backend. It means moving the SDK into a separate container or service. The move provides better security isolation, which matters because the agent has access to tools like Bash, file system operations and web requests.